**Decision guide: which grading method fits an eval of Claude's answers**

An eval tests models, such as several Claude models running the same prompt, by grading each answer they return. There are three ways to grade: code, an LLM judge, or a person. The rule taught in Claude Academy's Introduction to Evals course is to pick the quickest method that is also reliable and scales. Work through these questions for each field of the output.

**Can the answer be checked by exact match or by a key phrase?** Use code-based grading. Your code checks that the answer equals the expected answer exactly, or that it contains a key phrase. This method is the quickest and the most reliable of the three, and it scales to any number of cases.

**Could two different sentences both be right?** Use an LLM judge, a second model that checks the answer and decides whether it is correct. A judge is quick, flexible, and scalable. Grade a sample by hand before you trust it with the rest.

**Is the work specialized and high-stakes, or does the answer come down to judgment?** Use human grading. A person reading each answer gives the best quality, but the process is slow and costly, so it comes last among the methods. For these kinds of work, people are still the right graders.

| Method | Strengths | Limit |
|---|---|---|
| Code | Quickest, most reliable, scales | Checks only exact matches and key phrases |
| LLM judge | Quick, flexible, scalable | Needs a hand-graded sample first |
| Human | Best quality | Slow and costly |